**OneNote and SharePoint lists with the Microsoft 365 connectors in Claude Desktop**

*Our team lives in OneNote and tracks projects in a SharePoint list. We set up the Anthropic-hosted Microsoft 365 connector for Claude Desktop on third-party inference, and I assumed both connectors see the same things. Why can't Claude get at these?*

The two connectors don't cover identical content. Four content types work only through the local connector, the one built into the desktop app: SharePoint lists, sharing links, HTML pages on SharePoint sites, and OneNote. The remote connector, which is the hosted one you configured, doesn't work with any of those four. To give Claude your notebooks and project list, set up the local connector.